**I figured Google Cloud would have its own model names and retirement dates for Claude. Is that why I'm getting a 404 on Claude Models on Google Cloud (Anthropic managed)?**

This offering has no separate names or dates. Claude Models on Google Cloud (Anthropic managed) uses the same model IDs as the Claude API, such as `claude-opus-5-6` for Claude Opus 5.6 and `claude-haiku-4-5-20251001` for Claude Haiku 4.5. It also follows the Claude API's lifecycle schedule, so the Claude API's model deprecation dates are the ones to track.

As for the error, a request for a model that your Anthropic organization has no access to returns a 404 `not_found_error`. Check access for the organization that setup created for your Google Cloud project, which is separate from any other Anthropic organization your company has.